At an appliance company, a support engineer named Hana built a bot that answers questions about a dishwasher manual. Every customer question triggers a new request to Claude, and every request carries the whole hefty PDF again, encoded inline as base64 data. The requests are awkward to build and always repeat the same content.

Her case matches both situations where the Files API of the Anthropic API is particularly useful: the same file is referenced multiple times, and the file is large enough to be cumbersome in every request. With the Files API, Hana uploads the manual ahead of time in a separate API call and receives a file metadata object with a unique file ID. Each later message references that ID rather than including the raw PDF data.